**Copy conversation button**

The Copy conversation button arrived in Claude Code on the web with version 2.1.348, released December 15, 2026. It was added to some cloud and Remote Control sessions, not all of them. The button was offered in a particular situation: when copying a long conversation missed some of its messages.